Cmd+F6 (Ctrl+F6 on Windows) moves focus to the formatting toolbar in Claude Docs after you select some text. The Left and Right arrow keys move between buttons, Return or Space uses a button, and the Down arrow key opens a drop-down such as text style or list type. Escape or Tab returns you to the text with your selection kept. The usual shortcuts also work directly in the text, such as Cmd+B (Ctrl+B on Windows) for bold, and a screen reader announces the result.